**No cleaning step between the download and the prompt**

Claude Haiku (`claude-haiku-5-5`) produces a concise summary from a web page that has been neither parsed nor cleaned in the Claude Cookbook's Python recipe for summarizing web pages. Its example output, for Wikipedia's 96th Academy Awards article, is a short overview with a list of key points. The code downloads the page with the `requests` library and copies the result into the variable that the prompt embeds:

```python
response = requests.get(url, headers=headers, timeout=30)
if response.status_code == 200:
    page_content = response.text
```

What reaches the Claude API inside the prompt is the untouched `response.text`.